**Q: My script printed "no severity line" for a Claude Code Review check run. No line means no findings, so I can pass the build?**

Don't read it that way. The severity line is the HTML comment on the first line of the `Claude Code Review` check run's Details text that holds finding counts as JSON. This GitHub CLI command reads it:

```bash
gh api repos/OWNER/REPO/check-runs/CHECK_RUN_ID --jq '
  (.output.text | split("\n") | first
 | scan("^<!-- code-review-severity: (.*) -->$")[0] | fromjson)?
  // error("no severity line")'
```

When the line is missing, the command prints an error containing `no severity line` and exits with a non-zero status. Treat that as no verdict, not as zero findings. Check the title first, too: a run whose title starts with `Code review not repeated` omits the line while Important findings remain open.